Claude's advisor tool, available in beta as a server-side tool of the Claude API, pairs two models inside one request. The executor, a faster and lower-cost model, does most of the token generation. The advisor, a higher-intelligence model, is consulted for planning and supplies strategic guidance while the executor's generation is still under way. The executor is the request's top-level `model`, and the advisor is the `model` in the tool definition. Pairings are restricted: the advisor must be at least as capable as the executor, or the request returns `400 invalid_request_error`.